A 3D-printing shop's agent condenses long design chats but must keep the latest exchange exact, sometimes while a print job is still reporting progress. Anthropic's keep-recent-turns example for threshold compaction (beta, Claude Messages API, header `compact-2026-01-12`) pauses at the `compaction` block holding the summary, then rebuilds the list in Python:

```python
messages_after_compaction = [
    {"role": "assistant", "content": [compaction_block]}
] + preserved_messages
```

`preserved_messages` comes from `messages[-3:]`, the previous exchange plus the current user message, with thinking blocks removed.

Async tools, whose calls can return several `tool_result` blocks, add two checks before rebuilding. Was a call still running at the block, meaning its latest earlier result has `status: "running"`? Does one of the three kept messages hold a `tool_result` for a call made before them? If either is true, the calls need the original messages: keep the list, append the response and continue the request.